A partner drafting an indemnity clause remembers seeing good wording in an earlier deal and would like to start from it. She asks a colleague whether the Definely plugin in the Claude marketplace can search for earlier material or whether it only examines the contract in hand. The plugin, listed as structured contract review tools for legal teams, has five tools that search what their names call a vault:

```
find_precedent_in_vault
find_similar_precedent_in_vault
find_document_in_vault_by_name
find_similar_items_in_vault
find_items_by_name_in_vault
```

Two of the names concern precedent, one of them similar precedent. One finds a document by its name. The remaining two find items, either similar ones or ones with a given name. For the partner's indemnity clause, the two precedent tools are the ones whose names match the task. These five are a quarter of the plugin's 20 tools.